**Pre-launch checklist: model availability, quotas and pricing for Claude Models on Google Cloud (Google managed)**

Claude Models on Google Cloud (Google managed) is the offering that Google operates as part of Google Cloud's Agent Platform. Several details that affect a launch are therefore published by Google Cloud, and each has its own page.

1. **Confirm that your region offers the model.** Google Cloud's "Anthropic Claude models on Agent Platform" page, at docs.cloud.google.com/gemini-enterprise-agent-platform/models/partner-models/claude, shows which Claude models are available in each region. That page also carries the steps for setting up a Google Cloud project to use Agent Platform.

2. **Note the retirement date.** The same page gives the retirement dates of the Claude models, so look up the one you plan to depend on while you are there.

3. **Review your quota.** Rate limits and quotas for this offering are managed by Google Cloud. Its "Quotas for Anthropic Claude models" page explains them and describes how to request an increase. Read it before moving production traffic.

4. **Look up the price.** Invoices come from Google Cloud, and its "Generative AI pricing" page lists the prices. The endpoint type (global, multi-region or regional) also affects what you pay.

The region you verified in step 1 is a value you pass when creating the client. With the Python SDK, install the package first:

```bash
pip install -U "anthropic[vertex]"
```

Then create an `AnthropicVertex` client. This example uses the global endpoint, and `MY_PROJECT_ID` stands for your own project ID:

```python
from anthropic import AnthropicVertex

project_id = "MY_PROJECT_ID"
region = "global"

client = AnthropicVertex(project_id=project_id, region=region)
```